Nobody at the ski-rental startup learned that their inventory agent had been halted until a shop manager phoned to ask why counts were stale. The daily review had done its work, but the results sat unseen because no one had signed in to look.

The team runs a self-hosted Claude Managed Agents server with risk detection, which has Claude review agent sessions each day and can pause risky agents automatically. The missing piece is email. Connect a mail server to the server once, and risk detection can send alerts. After that, the team gets notified when a daily check finds new high-risk sessions or pauses an agent. A high-risk session is one where the agent did something risky, found a way to do it, or attempted to. The pause notice matters here because a paused agent stays paused until an administrator resumes it.